**Q: I set `GIT_ASKPASS`, so Claude Code should pop up my password helper when cloning our private plugin marketplace over HTTPS. Instead the clone just fails. Why?**

Claude Code turns off git's prompts and askpass programs for this clone, and that includes the program in `GIT_ASKPASS`. Whenever git would need to ask for a credential, the clone fails without prompting.

What does work over HTTPS is a git credential helper. Access you've set up through `gh auth login`, the macOS Keychain, or `git-credential-store` is picked up. Get the credential in place through one of those, then run `/plugin marketplace add` in a session, or `claude plugin marketplace add` in your shell, again.